After a user connects a calendar halfway through a conversation, Wei's scheduling assistant adds a new booking tool to its in-process MCP (Model Context Protocol) server. Unsure whether Claude would see the addition, Wei has been restarting the whole session each time.

With the TypeScript Agent SDK, the `sdk_mcp_tools_list_changed` capability covers this. When the Claude Code CLI implements it, a `tools/list_changed` notification from an SDK MCP server makes Claude Code list that server's tools again, so a tool added mid-session reaches Claude. Claude Code advertises the capability in v2.1.286 or later.

Wei checks the `capabilities` array on `SDKSystemMessage`, the initialization message:

```typescript
if (message.type === "system" && message.subtype === "init") {
  const toolsRefresh =
    message.capabilities?.includes("sdk_mcp_tools_list_changed") ?? false;
}
```

When the result is true, his server sends the `tools/list_changed` notification after adding the tool, and the restart is no longer needed.